A spreadsheet add-in lets users choose among several Claude models and shows a live gauge of reasoning effort. The gauge moves for Claude Sonnet 5.6 but stays at zero for Claude Opus 4.8, even though both requests use identical settings, including `display: "summarized"`.

The gauge reads `estimated_tokens`, the field that the beta `thinking-token-count-2026-05-13` header adds to streamed `thinking_delta` events. Whether estimates arrive depends on the model together with `display`, the setting that controls what thinking text is returned.

| Model | `display` values that get estimates |
| --- | --- |
| Claude Opus 5.6, Claude Sonnet 5.6 | Any |
| Other models | Any except `"summarized"` |

Claude Opus 4.8 falls in the second row, which explains the empty gauge. The developer can use a different value for it, such as `"omitted"`, or hide the gauge when that model is returning summaries.